Roughly three advisor calls in a conversation is the point where caching the advisor model's prompt begins to cover its cost. A short task whose executor model asks for guidance once or twice spends more on writing the cache than it recovers from reads, whereas a long agent loop gains more as calls accumulate. Use the expected call count to decide whether to set `caching` on the definition of the advisor tool, a beta Claude API feature.